**Our reporting job reuses the same big Claude system prompt, but the calls are spread out over the hour. I was told the cache always lasts five minutes. Can Java ask for longer?**

Five minutes is one of two choices. In the Claude Java SDK, the prompt cache marker `CacheControlEphemeral` has an optional `.ttl(...)` call on its builder that sets the time to live, meaning the lifetime of the cached content. It accepts `CacheControlEphemeral.Ttl.TTL_1H` for one hour or `CacheControlEphemeral.Ttl.TTL_5M` for five minutes. For your spaced-out calls, set the one-hour constant on the block you cache:

```java
.systemOfTextBlockParams(List.of(
    TextBlockParam.builder()
        .text(longSystemPrompt)
        .cacheControl(CacheControlEphemeral.builder()
            .ttl(CacheControlEphemeral.Ttl.TTL_1H)
            .build())
        .build()))
```

Because `.ttl(...)` is optional, `CacheControlEphemeral.builder().build()` is also valid.